Exploring lineage from Claude, and looking up business intelligence (BI) reports that sit downstream, are each matched by a tool in a Claude marketplace plugin for data & AI observability. Lineage is handled by `getAssetLineage`, and downstream BI reports by `getDownstreamBiReports`. Both tools are part of the Monte Carlo MCP server, with MCP short for Model Context Protocol.